Dmitri has written the code that lets Claude query his clinic-scheduling product, and he has marked the ticket done. Nobody has signed in through Claude yet, and the code has never faced a real conversation.

What he wrote is an MCP server, the service a Claude plugin's connector points at to reach a product or data. Building one for a plugin has three parts: implementing the server, setting up authentication for Claude's clients, and testing it against Claude. Dmitri has finished only the first.

For the test, he can add the server to Claude as a custom connector and try it there before he publishes the plugin. If his server were a local one, he would have another packaging option as well, since a local MCP server can be packaged as a desktop extension.